**Broken Link Checker: An Overview**

Broken Link Checker is a plugin listed in the Claude marketplace. Its job is to find two kinds of faults on the web: links that are broken and images that are missing. The check can cover a whole website, or it can be limited to one page. In either case, the result is a short list of repairs.

The marketplace listing describes how the findings are organized. Claude groups the dead links by cause, so links that fail for the same reason appear together. For each dead link, the listing says, Claude answers three questions:

1. Where is it?
2. What is wrong?
3. What should be done?

Two components are included in the plugin. The first is named Pagespool for Broken Links, and it connects to api.pagespool.com. The second is named broken-link-checker. That second name is the plugin's own title written in lowercase with hyphens, but it refers to one of the two included parts, while Broken Link Checker in title case refers to the plugin as a whole.